A developer at a marketing agency has been asked to link the team's AI assistant, Claude, to the ad system where the agency's clients run their TikTok campaigns. Before writing anything custom, he wants to find out whether a standard connection already exists and what it is built on.

The TikTok for Business MCP Server is that connection. According to its listing in the Claude marketplace, the server is "a standardized bridge built on the Model Context Protocol (MCP)." The listing says it enables both developers and advertisers to connect Claude directly to the TikTok Ads platform, so it is aimed at the agency's media buyers as well as at him.

He can find it in the Claude marketplace under the plugin name TikTok for Business, where the page offers an "Add to Claude" link.